**Q: We generate a different JSON output schema for nearly every request to Claude Sonnet 5.6. Now some calls fail with a 429 and `schema_compilation_rate_limit_exceeded`. What limit is that? Our token usage looks fine.**

This one is about schema compilation time, not tokens. On Claude Opus 5.6 and Claude Sonnet 5.6, your organization has a share of time for compiling JSON output schemas. The Claude API returns a 429 with error code `schema_compilation_rate_limit_exceeded` once that share is used up.

There are two fixes: retry later, or send fewer different schemas. Since you build a new schema for almost every call, the second applies directly, so consolidate your variants into a smaller set. On Amazon Bedrock and Vertex AI, the same condition arrives as a 529 rather than a 429.